An operations director at a regional logistics company has been asked to roll Claude out to more departments, and she wants to understand how to keep the bill under control before she agrees. She has less than an hour to spare this week and cannot commit to a live event.

Anthropic's webinar "Scaling Claude with Cost Controls" fits that gap. It is available on demand and runs 45 minutes. Anthropic describes it as a practical session on Claude Enterprise cost controls. The webinar demos important settings throughout, so she can see the controls in use, and it speaks to how best to think about deploying Claude across an organization, which is the decision in front of her. The featured speaker is Mark Dominguez of Customer Success at Anthropic. She can find it at https://claude.com/resources/webinars/scaling-claude-with-cost-controls-sept-2026.